**Which wait, which percentile, which platform?**

A claim that a Claude API workload got faster leaves questions open. Was the wait in question the first visible output or the finished task, and the typical case or the slow tail? What quality bar had to hold, what cost limit applied, and on what platform? Where and when was the baseline taken, what was in scope, and which documentation pages were consulted on which dates? A latency optimization report answers all of these in one place, the part titled "What was assumed".